**Q: Does Anthropic publish anything for Claude that helps write button labels and error text?**

Yes. The Design plugin in Anthropic's GitHub repository anthropics/knowledge-work-plugins includes a skill named ux-copy, defined in the file design/skills/ux-copy/SKILL.md. It writes new UX copy or reviews existing copy for any interface context. That covers microcopy (the short pieces of text in an interface), error messages, empty states and CTAs (calls to action, such as button labels).

You invoke it with a slash command followed by the context or the copy you want reviewed:

```
/ux-copy <context or copy to review>
```

The Design plugin is designed primarily for Cowork, Anthropic's agentic desktop application, and it also works in Claude Code.